**Which fields are guaranteed on a ReportFindings finding?**

*Parsing `ReportFindings` input, TypeScript Agent SDK. What's always present per finding? Is `line` zero-based?*

Three string fields are required on every item of the `findings` array, and `line` is optional and 1-indexed:

```typescript
file: string;
line?: number;
summary: string;
failure_scenario: string;
```

- `file` is the path the finding is in, relative to the repository.
- `summary` states the defect.
- `failure_scenario` describes the concrete inputs and state that lead to the wrong output or the crash.
- `line`, when present, is the line the finding anchors to, counted from 1.

`ReportFindings` is the tool through which code-review findings reach Claude Code as a structured list, and it requires Claude Code v2.1.196 or later.